# Design Note: How a Claude Code Agent Team Comes into Being

**Scope.** This note covers agent teams, an experimental Claude Code feature that stays disabled until `CLAUDE_CODE_EXPERIMENTAL_AGENT_TEAMS=1` is set in settings.json or the environment.

**Trigger.** You start a team by asking Claude for teammates. Mechanically, a teammate launches when Claude calls the Agent tool with a `name` while the feature is enabled. Two kinds of call are exempt: a fork, and a call that passes `isolation` on the call itself. Claude Code does not ask you to confirm the launch.

**Side effect.** Claude also gives names to ordinary subagents on its own initiative so that it can message them later. Such calls meet the same condition, which means a team can form when you never requested one. Anyone who wants subagents instead should turn agent teams off.

**Resulting structure.**

| Component | Purpose |
| :- | :- |
| Team lead | The main session; it spawns teammates and coordinates work |
| Teammates | Separate Claude Code instances working on assigned tasks |
| Task list | Shared work items for agents that have the Task tools |
| Mailbox | The messaging system between agents |

Agents that lack the Task tools coordinate through messages rather than the shared list.

**Configuration ownership.** The team config at `~/.claude/teams/{team-name}/config.json` belongs to Claude Code. It is generated automatically at session startup and updated as teammates join, go idle or leave. Since it stores runtime state, including session IDs and tmux pane IDs, you should neither create nor edit it. A project cannot supply its own version: a file such as `.claude/teams/teams.json` isn't recognized as configuration and is handled like any other file. Reusable teammate roles are defined with subagent definitions.